**I'm writing an onboarding wiki for TypeScript devs who reach Claude through different clouds. Can someone list every platform package and the client inside it?**

The Anthropic TypeScript SDK has five platform packages, and each one is installed with `npm install`:

- `@anthropic-ai/vertex-sdk` provides `AnthropicVertex`, for Claude Models on Google Cloud (Google managed).
- `@anthropic-ai/google-cloud-sdk` provides `AnthropicGoogleCloud`, for Claude Models on Google Cloud (Anthropic managed). This client is in beta.
- `@anthropic-ai/bedrock-sdk` provides two Amazon Bedrock clients: `AnthropicBedrockMantle` for the `bedrock-mantle` endpoint and `AnthropicBedrock` for the `bedrock-runtime` endpoint.
- `@anthropic-ai/aws-sdk` provides `AnthropicAws`, for Claude Platform on AWS. It is available in beta.
- `@anthropic-ai/foundry-sdk` provides `AnthropicFoundry`, for Microsoft Foundry.

A developer on Foundry, for example, runs:

```bash
npm install @anthropic-ai/foundry-sdk
```